# A sample term with the Law Student Plugin, in order

This timeline sketches one way a student might move through a course using the Law Student Plugin from Anthropic's claude-for-legal repository. Commands follow a single pattern, `/law-student:<skill-name>`.

**Before anything else.** The student runs `/law-student:cold-start-interview`. It is an about-you interview paired with a materials intake. It records the student's classes, bar jurisdiction and materials, and asks which learning style the student wants, drill-me or explain-to-me.

**As cases are assigned.** The student calls `/law-student:case-brief [case]`. Whichever learning style was chosen, the skill supplies a template in the student's preferred format and pushes back on what the student puts in it. It does not brief the case. Pasting the case text lets the skill extract the court's own wording into the slots. The plugin's README characterizes this as pointing at the source, not writing for the student.

**As rules accumulate.** The student uses `/law-student:flashcards [subject]` to generate cards or to be drilled on them. Cards are handled with Leitner-style buckets, a method of grouping cards by how well they are known, and with per-subject markdown. A `--session <n>` mode is available.

**When graded work arrives.** Ahead of a take-home exam, graded writing assignment, journal note or paper, the README says to check the school's honor code and the AI policy in the professor's syllabus. It notes that many schools ban or limit AI on graded work and that rules vary by course and professor. Use where it is prohibited counts as an honor code violation, with consequences borne by the student. Doubts should go to the professor in writing, and the README says not to work around the guardrails.